"Anthropic runs it, so the size cap must be the same," says an engineer at a sheet-music catalog company. He plans to send 45 MB requests to Claude through Microsoft Foundry, including a call beforehand to count the tokens.

That assumption is wrong. The three Anthropic-operated cloud platforms are Claude Platform on AWS, Claude Models on Google Cloud (Anthropic managed), and Microsoft Foundry, and each supports Messages and Token Counting requests of up to 32 MB. The 128 MB limit for those two endpoints belongs to the first-party Claude API. At 45 MB, both the message and the token count are too large for Foundry, and switching to either of the other two Anthropic-operated platforms would not help. He can cut the requests to 32 MB or less, or use the first-party API. The platform's documentation gives the current values.